Claude Fable 5 posted the best Python pass rate in JetBrains's evaluation suite, according to JetBrains CTO Vladislav Tankov in an interview Anthropic published on August 13, 2026. It scored 44.3%, compared with 28.2% for Opus 4.8, which Tankov called a 16-point jump. In a head-to-head comparison, he said, Claude Fable 5 solved 18 Python tasks that Opus 4.8 missed and lost only 2.